**My Search Console generative AI numbers are driving me up the wall. The chart total says one thing, and the page and country totals say something else. Is there a Claude skill for sorting this out?**

There is one in the AEO & AI Overview Optimizer plugin by Automations.app, listed in the Claude plugin marketplace. The skill is called `aio-aggregation-reconciliation`. According to the listing, it reconciles mismatched Search Console generative AI totals across the chart, page, country, device and date views. It does so by making four kinds of scope explicit: canonical scope, aggregation scope, row-limit scope and date scope. Like the rest of the plugin, it is described as written guidance only, with no built-in network client or telemetry.